Moderators at a classified-ads site approve takedowns inside a multistep review process. Sometimes a pending item disappears, and the backend's late answer is rejected with a 400.

The process is a workflow run in Claude Managed Agents with async tools (beta, header `managed-agents-2026-04-01`). A run's thread follows the rules for a subagent's thread and adds two of its own. First, a stop other than the budget fails the thread, ends its scripts and closes its open calls, even calls that wait on the developer. Second, when the server accepts the thread's result, it also ends the thread's scripts and closes their calls.

A result sent for one of those closed calls can return 400 once the server has archived the thread. The backend should expect that response and clear the pending item.